**What should the screenshot and click handlers hand back in a Claude browser driver? Same kind of object?**

They differ. In Anthropic's example driver for the SDK browser toolset (beta, Python and TypeScript), `screenshot` returns a `BetaScreenshotResult` containing base64 PNG data for the tab named by `input.tab_id`, with media type `"image/png"`. `left_click` clicks `input.target` in `input.tab_id` and returns nothing, and Claude then reads "Clicked."

```python
def screenshot(
    self, context: BetaToolsetCallContext, input: BetaBrowserScreenshotInput
) -> BetaScreenshotResult:
    data = self.backend.png_base64(input.tab_id)
    return BetaScreenshotResult(data=data, media_type="image/png")

def left_click(
    self, context: BetaToolsetCallContext, input: BetaBrowserLeftClickInput
) -> None:
    self.backend.click(input.target, input.tab_id)
```

`self.backend` is your own automation wrapper. In TypeScript, the screenshot field is `mediaType` and the click member returns `Promise<void>`.